Claude for Legal (anthropics/claude-for-legal) is Anthropic's repository of reference agents, skills and data connectors for legal workflows. According to its contributing guidance, everything in it is markdown and JSON, and the route for contributors is summed up as "Fork, edit, PR.", meaning fork the repository, edit the files and open a pull request. The repository is licensed under the Apache License, Version 2.0, with copyright 2026 Anthropic PBC.